`anthropic.MessageBatchNewParams` is the argument that describes a new Claude message batch in the Anthropic Go SDK. Its `Requests` slice holds one entry per request, each with a `CustomID` and `Params`. Passing it to `client.Messages.Batches.New` creates the batch in the Message Batches API and returns two values: the batch, with its `ID` and `ProcessingStatus`, and an error.

```go
batch, err := client.Messages.Batches.New(ctx, anthropic.MessageBatchNewParams{
    Requests: []anthropic.MessageBatchNewParamsRequest{
        {
            CustomID: "request-1",
            Params: anthropic.MessageBatchNewParamsRequestParams{
                Model:     "claude-opus-5-6",
                MaxTokens: 16000,
                Messages: []anthropic.MessageParam{
                    anthropic.NewUserMessage(anthropic.NewTextBlock("Explain how tides form")),
                },
            },
        },
    },
})
if err != nil {
    log.Fatal(err)
}
fmt.Println(batch.ID, batch.ProcessingStatus)
```